An online bookstore has Claude read customer reviews and mark those that give away the ending. The developer labeled 60 reviews, some with spoilers and some without, and his script prints a single line: 51 of 60 passed. He can't say whether the nine failures are spoilers that slipped through or harmless reviews that were hidden.

His dataset has the right shape. An eval dataset for a Claude app should contain labeled positive cases (here, reviews with spoilers) and labeled negative cases (reviews without). When it does, grading should not be collapsed into one pass-rate, because that number merges two different kinds of error.

The fix is in the reporting. He keeps the label on each case and scores the groups separately: precision and recall on the positives, specificity on the negatives, and the false-positive rate, with overall accuracy next to them. The nine failures then sort into missed spoilers and false alarms.